**An agent's script reads other people's sessions**

A data-analytics team assigned roles carefully, then ran all sessions in one long-lived container with an environment key in its variables. A script written by the agent could pick up that key.

Roles in self-hosted Claude Managed Agents don't cover this case. They limit only the requests that a caller makes with their own token. Code that an agent runs can call the server with any credential that its sandbox holds. An environment key is a broad credential: it can read events and post tool results in every session in its environment. One analyst's session could thus read or feed results into a colleague's.

The fix has two parts. Run each session in a sandbox of its own, and keep the environment key out of that sandbox. The get-started stack and the Kubernetes deployment stack for self-hosted Claude Managed Agents both do this already.